Port 5900 is already taken on a backend developer's sandbox, so she started her remote-desktop server on 5901 and now needs the example to find it. The Computer Toolset Quickstart in Anthropic's anthropics/claude-quickstarts repository is configured through three environment variables.

`VNC_HOST` is the VNC server's host and defaults to `127.0.0.1`. `VNC_PORT` is the server's port and defaults to `5900`. `MODEL` chooses which model runs the task and defaults to `claude-sonnet-5-5`. She needs to change only the port:

```bash
VNC_PORT=5901 python run.py "Open a terminal, run date, and tell me today's date and time zone"
```

Leaving `VNC_HOST` at its default keeps the connection on localhost, which matters because the server runs without a password.